**Questions and answers: Claude in HubSpot's marketing team**

*What does HubSpot's marketing team use Claude for?*
According to the Claude Platform case study on HubSpot, marketers rely on two Claude features, projects and artifacts, to centralize campaign context and create content faster. Other departments work differently: engineers use Claude Code, linked to HubSpot's infrastructure through the Model Context Protocol (MCP), and customer success managers use Claude to get ready for customer conversations and write personalized follow-ups.

*What got people to start using it?*
Claude projects were the catalyst for adoption in both marketing and customer success. Kipp Bodnar, HubSpot's Chief Marketing Officer, explained the pattern: "Once somebody's done the hard work of finding the right context and creating a project with strong instructions, it just starts getting used and adopted." He added that those projects "covered the tangential use cases that other teams needed."

*Why does Bodnar think Claude suits marketing?*
His answer was about taste. "One of the things we love about Claude is that it has really good taste, and marketing's all about taste," he said. He also offered a general opinion, without naming a particular model version, that "The Claude models have always been very strong at writing, whether it be writing code or writing prose."

*Was there a measured result?*
HubSpot reported productivity increases of up to 40% across web development and content creation workflows. Marketing attributed the gain in part to Claude.

*How far can that number be generalized?*
It is described as illustrative only. HubSpot derived it from internal analysis of select implementations within specific departments through 2025, and results vary by configuration, usage and context.